Dmitri trades coins for immediate delivery and never touches derivatives. Before adding anything to Claude, he wants to see exactly which tools deal with his part of the market.

The CoinDesk Data & Indices Connector for Claude has six spot-market tools, where "spot" means buying and selling for immediate settlement. Its marketplace listing names them as follows:

```
fetch_spot_instruments
fetch_spot_tick
fetch_spot_ohlcv
fetch_spot_orderbook
fetch_spot_trades
fetch_spot_toplist
```

All six share the `fetch_spot_` prefix, so Dmitri can pick them out from the futures, options and index tools at a glance. OHLCV is the usual market abbreviation for open, high, low, close and volume. The listing's description mentions spot prices, orderbook depth and trade history among its data. Of all the connector's tools, `fetch_spot_toplist` is the only one with "toplist" in its name.